An on-call engineer is paged because something looks off with Claude apps gateway, the private HTTPS endpoint that his company's developers use to reach Claude models on Amazon Bedrock. He has never touched this service and needs to know where its records are kept.

The gateway sends two kinds of output to stderr: its audit events and its operational logs. Where that stream ends up depends on the compute track. His team followed the example AWS deployment on Amazon ECS with AWS Fargate, where the `awslogs` driver picks up the stream and delivers it to CloudWatch. The log group to open is `/ecs/claude-gateway`, and both the audit events and the operational logs are in it. That log group belongs to the ECS Fargate track. On Amazon EKS, pod logs don't reach CloudWatch by default and need a log collector installed first.